**Write rules for `default_installation_preference`**

`default_installation_preference`, the default installation setting of an organization's plugin marketplace in the Claude Enterprise Plugins API, cannot be returned to `null`. After a marketplace receives a default it always has one, matching the behavior in claude.ai. Sending the value that is already set has no effect. There is one exception. A marketplace that never had a default shows `not_available` without actually holding a setting, so the first write to it counts as a change, even when the value written is `not_available`.